# Local Review and CI/CD Review Compared in the Code Review Plugin

Anthropic's Code Review Plugin offers one command, `/code-review [--comment]`, and its README describes two ways of fitting it into pull request (PR) work: a standard workflow run locally, and a CI/CD pipeline.

| | Standard workflow | CI/CD |
|---|---|---|
| When it runs | After the PR is created | On PR creation or update |
| Command | `/code-review`, then optionally `/code-review --comment` | `/code-review --comment` |
| Where the review goes | The terminal, unless `--comment` is added | A comment on the PR |

The difference in destination comes from the flag. Terminal-only output is the default, and `--comment` posts the review on the pull request instead. In the standard workflow, the developer reads the terminal feedback, makes any necessary fixes, optionally posts the review and merges when ready. In CI/CD, the run is skipped if a review already exists.

Several things hold in both settings. The plugin needs a Git repository with GitHub integration, along with an installed and authenticated GitHub CLI (`gh`). CLAUDE.md guideline files are not required, though they are recommended for guideline checking. The command passes over closed, draft, trivial and already-reviewed PRs on its own, trivial automated PRs included, and it skips output when no high-confidence issue turns up.

A posted comment follows a set layout. It opens with the heading "Code review" and a count such as "Found 3 issues:". A numbered list follows, in which each issue states its reason, such as the CLAUDE.md rule it breaks or the cause of a bug, and links to the code on GitHub with the full commit SHA and a line range.